Lacking permission to open pull requests on the Model Context Protocol (MCP) specification repository does not block a Specification Enhancement Proposal (SEP) at its final step, because the leads of the working group open the pull request in that case. The expectation, though, is that the author has by then joined the working group and gained that access. Taking the SEP to review is the job of its sponsor, who presents it to the Core Maintainers.